**Getting skills into `/workspace/skills/<name>/` from Python**

To have a session's skills on disk and the standard tools ready without `EnvironmentWorker`, a Python worker for self-hosted Claude Managed Agents (beta) opens one `async with` block. Below, `client` is the SDK client and `work` is a work item that was already claimed, whose `work.data.id` serves as the session ID.

```python
from anthropic.lib.tools.agent_toolset import AgentToolContext, beta_agent_toolset_20260401

async with AgentToolContext(
    workdir="/workspace", client=client, session_id=work.data.id
) as env:
    # skills downloaded to /workspace/skills/<name>/
    tools = beta_agent_toolset_20260401(env)
```

The object bound to `env` is the `AgentToolContext`.